**Q: Is the Claude in the Google Workspace sidebar a stripped-down version? I assume my connectors and skills don't carry over.**

They do carry over, as long as you're signed in with your Claude account. Once you are, the Claude for Google Workspace sidebar in Docs, Sheets, and Slides offers the same models, connectors, and skills that you use in Claude. Connectors let Claude reach other tools, such as Google Drive, and a skill can save a format and steps for reuse. Anthropic stated this when it put the add-on into public beta on October 6, 2026.